The External Storage list endpoint of the Admin API returns your organization's customer-owned buckets for Enterprise Frontier Safeguards (EFS, in beta). Each External Storage is Anthropic's record of one bucket. The newest come first, and a page holds 20 by default. Passing `?limit=` raises the page size to as many as 1,000. To continue past the current page, send the `next_page` value from the response as `?page=`.

```
GET /v1/organizations/external_storage
GET /v1/organizations/external_storage?page=<next_page>
```